**Q: Our team has a house style and a template that we use for every presentation. I've been assuming that if I ask Claude for PowerPoint to add slides to one of our decks, it'll ignore all that and I'll have to restyle everything by hand. Is that how it goes?**

That assumption doesn't match what Anthropic describes. According to Anthropic's changelog, Claude for PowerPoint follows the look and conventions of the deck or template that you add to, so an existing deck serves as the guide for the new slides. Anthropic also says that Claude for PowerPoint starts from your templates. Both behaviors appear in the changelog entry that announced parallel slide building, in which Claude builds several slides at once.